Marta leads a team whose product depends on a Model Context Protocol (MCP) transport that is scheduled to go away. Her migration is running late, and her plan is to message a maintainer privately and ask for a few more months.

An informal request cannot move the date. Under the MCP Feature Lifecycle and Deprecation policy, any change to a feature's original deprecation or removal requires a Specification Enhancement Proposal (SEP). That covers extending the timeline, shortening it through expedited removal, and restoring the feature to Active. Marta therefore needs to propose an extension through a SEP with a sponsor, which Core Maintainers then decide on. If she argued for restoration instead, the SEP would have to supersede the deprecation SEP and document the changed circumstances.